A contractor named Tobias changed the wording of the merchant agent's prompt in Python and altered a custom tool definition. Before he hands the branch to his client, he wants to know whether the files used for the hosted version still match.

For the Managed Agents version of the merchant agent in anthropics/commerce-agents, two files are derived from code. The system prompt, `system.md`, comes from `merchant_agent.prompt`. The custom tools declared in the manifest, `agent.yaml`, come from `merchant_agent.tools.registry`. These custom tools are the presentation tools that the operator's portal executes, such as `present_metrics` and `present_change_preview`.

The script `scripts/check.py` answers Tobias's question. It compares `system.md` and the custom tools in `agent.yaml` with their sources. It does the same for the tool lists in `merchant-agent/managed-agents/README.md`, which name the merchant tools and the presentation tools, so the documentation is checked along with the two derived files.